Responsibility for honoring a custom tool's permission outcome in Claude Managed Agents (beta) falls on the application, because the application is what runs custom tools. Before executing any such call, the code needs to find out which of three results applies: `allow`, `ask` or `deny`. That result is stored in `evaluated_permission`. Java and PHP developers will find it as `evaluatedPermission`, while the C# and Go SDKs expose it as `EvaluatedPermission`. Code that ignores it can end up running calls that were denied or that still await approval.